Time freed up by AI agents was reported at every stage of the development lifecycle, not only in writing code. Code generation, documentation, testing and review each stood at 59%, while planning and ideation stood at 58%. Organizations supplied these self-reported figures in a late-2025 survey by Anthropic and Material, the basis of The 2026 State of AI Agents Report.